A network administrator runs the proxy that sits between the company's apps and the Anthropic API, and it passes only an approved list of headers. The commerce team is about to enable server-side clearing of old tool results and asks what has to be allowed.

On requests that carry `clear_tool_results_above_tokens`, the runtimes in the anthropics/commerce-agents repository pass the beta name `context-management-2025-06-27` through the SDK's `betas` parameter. That parameter becomes the `anthropic-beta` header. On the Bedrock Invoke API, the name also goes into the request body's `anthropic_beta` list.

The beta name is needed because server-side context editing is in beta on every platform. The repository's deployment guide states that a gateway in front of the API has to let that header through, so the administrator adds `anthropic-beta` to the allowed list.